**`apps.projects.tags` (Anthropic Python SDK, beta)**

`client.beta.organization.apps.projects.tags` gives access to the tags of one project, identified by `claude_project_id`. Its `retrieve` method reads the tags with GET /v1/organizations/apps/projects/{claude_project_id}/tags. Its `update` method changes them with POST on the same path and accepts `**params` after the ID. The return type of both methods is `BetaProjectTags`.

```python
tags = client.beta.organization.apps.projects.tags.retrieve(claude_project_id)
tags = client.beta.organization.apps.projects.tags.update(claude_project_id, **params)
```